**Where async tools in Claude Managed Agents are available**

Async tools are a Claude Managed Agents feature that lets an agent keep working and answering messages while its tool calls run. Three platforms offer the feature: the Claude API, Claude Models on Google Cloud (Anthropic managed), and Claude Platform on AWS. Its status is beta on every one of them.

The Claude API and Claude Models on Google Cloud (Anthropic managed) share one list of 14 supported models. Grouped by family, they are:

- Fable: Claude Fable 5.2, Claude Fable 5.1, Claude Fable 5
- Mythos: Claude Mythos 5.2, Claude Mythos 5.1, Claude Mythos 5
- Opus: Claude Opus 5.6, Claude Opus 5.5, Claude Opus 5, Claude Opus 4.8
- Sonnet: Claude Sonnet 5.6, Claude Sonnet 5.5, Claude Sonnet 5
- Haiku: Claude Haiku 5.5

Claude Platform on AWS has a shorter list of 11 models. The three missing entries are the Mythos models, Claude Mythos 5.2, Mythos 5.1 and Mythos 5, which are not listed for async tools on that platform. Nothing else differs, so removing the Mythos row from the list above gives the exact AWS list.

Two entries stand alone in their groups. Claude Opus 4.8 is the single model from the Claude 4 generation that is listed for async tools, and Claude Haiku 5.5 is the single Haiku model. Both of them appear on all three platforms' lists.